**Q: First step of the legal-clinic cold-start interview is the practice-area questions, right?**

No, Part 0 comes before anything else. In the `cold-start-interview` skill of Anthropic's `legal-clinic` plugin for law school clinics (repository anthropics/claude-for-legal), Part 0 covers three things in order. It opens with a role check on who is running the setup, which must be the supervising attorney. Next come the ethical and confidentiality preconditions. Last is a check of which integrations, such as case management and document storage, are connected. Claude is told to write the Part 0 answers to the plugin config, a CLAUDE.md file, under the headings `## Who's using this` and `## Available integrations`. Questions about the clinic and its practice areas follow in Part 1.